Priya runs operations for a sales department whose Claude groups all have names starting with "Sales". Her current script downloads every group in the company and then discards the ones that belong to other departments.

She can have the Claude API narrow the list for her. List Compliance Groups, called with `GET /v1/compliance/groups`, takes an optional string query parameter named `name_prefix` that filters groups by name prefix, meaning the beginning of the name. Its default is the empty string `""`, which her script has been using by leaving the parameter out.

```bash
curl "https://api.anthropic.com/v1/compliance/groups?name_prefix=Sales" \
    -H 'anthropic-version: 2026-10-21' \
    -H "Authorization: Bearer $ANTHROPIC_COMPLIANCE_API_KEY"
```

The groups in the response's `data` array are then filtered by the prefix `Sales`, and her discarding step is no longer needed for that purpose.